A request to the Claude API's organization webhook endpoints API that comes back `404`, as though no such API existed, may simply be missing its beta header. These endpoints are in beta, and a call like `GET /v1/organizations/webhooks/{webhook_endpoint_id}` returns `404` whenever the header is absent. The header that each request needs is `anthropic-beta` with the value `webhooks-2026-10-07`.